`delete:compliance_user_data` is the scope for deletes on the Compliance API's content endpoints. It goes on a Compliance Access Key, the key type created in claude.ai by the primary owner or an organization owner, alongside `read:compliance_user_data`, which gives access to content such as chats, files, and projects. A standalone Claude Console organization, meaning one without a parent organization, cannot create a Compliance Access Key, and the content endpoints are not available to it.